**I tried identifying my Linux process by its path with a `unix:path` selector in SPIRE. Isn't that supposed to work out of the box?**

It needs one extra setting. The `unix:path` selector is available, but it requires `discover_workload_path = true` in the SPIRE Agent's unix workload attestor configuration.

Selectors are the runtime attributes that a SPIRE registration entry maps to a SPIFFE ID, and each workload that calls the Claude API through Workload Identity Federation needs such an entry. Outside Kubernetes you use host-level selectors. A user ID selector such as `unix:uid:1000` is one option. If you prefer `unix:path`, enable `discover_workload_path` in the agent's configuration.